The developer of an aquarium-care assistant writes short help answers about the service behind her app. In one draft she splits the HIPAA line in two. She marks conversations as not eligible but guesses that the saved persona and tool list might be treated differently, since they hold only settings.

That split doesn't exist. The saved persona is an agent configuration in Claude Managed Agents (beta): a reusable, versioned bundle of model, system prompt, tools, MCP servers and skills. The HIPAA status of Managed Agents is "Not eligible", and it applies to all Managed Agents sub-features, agent configurations among them. No part of Managed Agents can supply HIPAA eligibility to a workload. Her answer becomes a single line: Claude Managed Agents, including its agent configurations, is not eligible for HIPAA.